**When a commerce-agents host must save the whole conversation again**

A host of the anthropics/commerce-agents shopping agent has to store its entire `messages` list again whenever `turn_complete` reports a nonzero `results_cleared`, because a long list has then been compacted. Compaction belongs to a loop that also forces grounding reads, supplies the context as a second system block, and closes the turn on its chips through `round_closes_turn` in `commerce_common/turn.py`. This is the loop that `shopping_agent_runtime` uses with a model before 5.5, and `docs/deployment.md` sets it beside the other loop under "Earlier models".